**Q: I ran a plugin install in Claude Code, and the error I got back was about a missing marketplace. I never touched a marketplace. Why is it complaining about one?**

Every Claude Code plugin install depends on a marketplace, because marketplaces are the catalogs Claude Code installs plugins from. The install form `/plugin install <plugin>@<marketplace>` even names the catalog after the `@`. If that marketplace is missing, the install can't succeed.

Keep in mind that a plugin error comes from the stage that produces it, and that stage isn't always the command you typed. Your command was an install, but the failure belongs to the marketplace stage. Treat it as a marketplace problem and look at whether that marketplace has been added.